**When Things Run in the Legal Builder Hub Plugin**

Legal Builder Hub is a plugin in Anthropic's claude-for-legal GitHub repository that helps legal users discover and install community skills. Its README draws a line between two kinds of activity. Interactive commands, such as `/legal-builder-hub:registry-browser` or `/legal-builder-hub:skill-installer`, run when the user invokes them, and they are meant for the times when someone is working a matter. Scheduled agents run on a schedule instead, and their job is to catch what moves while the user isn't looking.

The scheduled agent that the README lists is registry-sync. A registry here is a GitHub source of community skills, and the watched registries are the ones the plugin follows for the user. registry-sync checks those registries for skills that are new or have been updated, then posts notifications according to the user's update preferences. By default it runs weekly.

The related-skills-surfacer has a trigger of its own. It runs inside other plugins, so while the user is doing a task there, it checks whether the community has something relevant to that task. It can also be called directly as `/legal-builder-hub:related-skills-surfacer`.

Learning that a skill has changed is separate from taking the change. The notes in the plugin's README say that auto-update is off by default and that a user can turn it on for an individual skill if they trust the source. The README's security discussion adds that the auto-updater shows the full diff, requires explicit approval per update, and has no auto-apply mode.